**Reconstructing a lost-reasoning incident from logs**

Explaining why a conversation lost earlier reasoning on a Claude model with preserved thinking, such as Claude Mythos 5.2, depends on what each request logged. Placing the event takes the conversation id, turn index and request id. Knowing whether anything was checked takes the count of replayed thinking blocks. A rejection is captured by the HTTP status plus the error text of a 400. The Claude API's own reports complete the record: the unpublished `anthropic-thinking-prefix-mismatch` header whenever it arrives, and each entry in `input_transformations`.